**granular-scopes.md in the Zoom plugin**

`granular-scopes.md` is a reference file in the OAuth skill of the Zoom plugin, which lives at `partner-built/zoom-plugin` in Anthropic's knowledge-work-plugins GitHub repository. It maps Zoom API endpoints to granular OAuth scopes and draws on Zoom's developer docs. Its Zoom Phone scopes follow the pattern `phone:<action>:<resource>:<level>`, where the action is read, write, update or delete. Every endpoint under Phone Devices, Phone Numbers, Phone Plans, Phone Roles and Private Directory appears with both an `:admin` and a `:master` variant.

```
phone:update:device:admin
phone:update:device:master
```